Cloud scheduled tasks on claude.ai, previously known as routines, can be created, updated, run and listed from Claude Code with the `/schedule` command, which relies on the `RemoteTrigger` tool. From v2.1.317 onward, permission is needed before a task is created, changed, or run. Access has three limits. Your plan must be Pro, Max, Ultra, Team, or Enterprise. Certain organization policies take the tool away. Amazon Bedrock, Claude Platform on AWS, Google Cloud's Agent Platform, and Microsoft Foundry don't offer it.